The Autonomous Coding Agent Demo in Anthropic's claude-quickstarts repository asks for 200 features in its prompts, a figure designed for comprehensive coverage. The count can be lowered by modifying `prompts/initializer_prompt.md`, for example to 20-50 features for a quicker demo. A different file, `prompts/app_spec.txt`, controls what gets built, and editing it specifies a different application.